**Q: Model comparison tables have a "Default effort" column. What does it tell me, and what if a model has nothing there?**

It gives the default value of the effort parameter on the Claude API, meaning the level that applies when your request doesn't set one. Effort steers adaptive thinking, the mode in which the model decides how much to think.

| Default | Models |
| :-- | :-- |
| `high` | Claude Fable 5.2, Claude Sonnet 4.6 |
| `medium` | Claude Opus 5.6, Claude Sonnet 5.6, Claude Haiku 5.5 |

An empty entry has a specific meaning: a model listed without a default effort value doesn't support the effort parameter. All five models above have a value, so each of them supports it.